# Interview Question with a Model Answer: An Agent's Tasks Doubled in Length

**Question.** A research agent on the Claude API used to finish in about 10 turns and now takes about 20. Spend per task has far more than doubled. Explain the jump and say what you would do first.

**Model answer.** The jump follows from how agentic tasks are sent. Each turn includes the system prompt, the tool definitions and every prior turn, so a 40-turn task, for example, transmits its opening turn 40 times. If turns are assumed to be equal in size, 10 turns send 1 + 2 + … + 10 = 55 turns' worth of history, and 20 turns send 210. That is nearly four times the input for twice the length, which matches cost growing with roughly the square of turn count.

I would begin with the free wins, the levers that reduce spend and leave quality intact. Prompt caching is one of them, and it targets the repeated input directly. The tradeoff levers, which are budgets, effort, model choice and multi-model architectures, would wait until the end, because their savings come out of quality.

**Follow-up.** How much will caching save?

**Model answer.** I cannot give a figure until I know the model. Cached input is read at a small fraction of the base input price, and that fraction differs between models. I would take the cache-read rate for this agent's model from the Pricing page and apply it to the input that is shared and byte-stable across requests.

**What interviewers listen for.** Strong candidates trace the growth to resent history, put free wins ahead of tradeoffs, and decline to quote one cache-read rate for all models.